A freelance grant writer named Tomás keeps repeating the same background to his AI assistant: which funders he targets, how each client likes to be described, what failed last year. He wants those details to persist, but he also worries about a growing pile of stale notes that no longer matter.

MCP Memory, a plugin by Mnemoverse in the Claude marketplace, is aimed at this kind of need. Mnemoverse describes it as "Hosted persistent memory for AI agents that learns which facts help and lets the rest fade." The description covers both of his concerns: the memory persists, and by Mnemoverse's account the useful facts are learned while the others fade. That behavior is the developer's own claim. To try it, Tomás can open the MCP Memory page on claude.com and use the "Add to Claude" link.